Tomas, a data analyst, has to decide what happens to the Claude account on his work email. A friend at another company described moving her chats into her employer's workspace, but he finds no such choice.

In a Claude Enterprise domain claim, which closes personal accounts on the company's email domain, the "Bring what you can" option isn't available if the organization has turned on HIPAA readiness or customer-managed encryption keys (CMEK). With either one on, starting fresh is the only option.

If Tomas wants a copy of his data, he should export it before the deadline, from Settings > Privacy in his personal account. The export leaves out copies of his artifacts and the original files he uploaded. His subscription is handled as in any claim: a Pro, Max, or Ultra plan bought directly from Anthropic is canceled automatically with a prorated refund.